**Q: Zoom RTMS video: which numbers pick the format, and what does `dataOpt: 3` mean?**

In the `@zoom/rtms` SDK, the library for receiving Zoom RTMS media, video format is chosen with the `codec` field of `setVideoParams`. The RTMS SDK quickstart in the partner-built Zoom plugin lists three values:

| `codec` | Format |
|---|---|
| 5 | JPG |
| 6 | PNG |
| 7 | H.264 |

With 5 or 6 the `onVideoData` callback deals in JPG or PNG frames, and with 7 it deals in H.264 NAL units. The `dataOpt` field has one listed video option, 3, which selects the single active speaker. The quickstart's own example combines `codec: 7` with `dataOpt: 3`, so it receives H.264 video of the active speaker.